# Self-test: verifying EFS on Claude Models on Google Cloud (Anthropic managed)

These exercises cover the last part of setting up Enterprise Frontier Safeguards (EFS), a beta feature: checking the workspace after you save your own bucket as its storage.

**Exercise 1.** An organization with a Legacy Zero Data Retention (ZDR) arrangement creates a new workspace with the **Enterprise Frontier Safeguards** card and its bucket selected. May its first requests contain sensitive data?

*Answer:* They may not. Legacy ZDR doesn't prevent Sealed Safety Data, the data assigned to the **Sealed Safety Data storage** setting, from possibly going to Anthropic-managed storage before the bucket selection takes effect. The organization begins with test requests that hold nothing sensitive.

**Exercise 2.** An engineer proposes moving a small share of production requests to the EFS workspace to speed up verification. Is that acceptable?

*Answer:* It isn't. Production remains on the existing workspaces, and the new workspace receives nothing but test requests, until 10 minutes after the first new object appears under `safeguards-data/slab/` in the organization's folder of the bucket.

**Exercise 3.** The first new object arrived at 16:20 in a bucket that no other workspace writes to. It is now 16:35, and nobody has opened the Claude Console. Is verification finished?

*Answer:* The 10-minute wait ended at 16:30, but only one of two checks is done. The objects are Sealed Safety Data alone. Someone still has to select the workspace on the Workspaces page and see the bucket in **Cases, transcripts** under **Data retention**. If that field is absent or shows something else, contact the Anthropic account team first.

**Exercise 4.** How does exercise 3 change if another workspace already sends data to the bucket?

*Answer:* The 16:20 object no longer shows that the change took effect. Ask the account team before sending real traffic.